**Extra keys on a served event are skipped**

Verification code for Anthropic's beta Access Transparency transparency log does not copy every key it finds on an Activity Feed event. It picks the keys belonging to the leaf version being rebuilt (a leaf version is a fixed field list for log entries) and ignores the rest. Take these three served fields:

```json
{
  "workspace_id": "wrkspc_01PaGUP2rbg1XDh7Z9W1CEpd",
  "workspace_uuid": "b6ce2143-1083-d4a7-247c-17530f55a076",
  "transparency_log_leaf_index": 17
}
```

The first one is carried into the entry. The two that drop out are `workspace_uuid` and `transparency_log_leaf_index`.